**PDF libraries in the code execution container**

The code execution container of the Claude API ships with eight libraries for PDF work: pypdf, pdfplumber, pypdfium2, pdf2image, pdfkit, tabula-py, reportlab[pycairo] and Img2pdf. The rest of its file-processing group consists of openpyxl, xlsxwriter, xlrd, python-docx, python-pptx, pyarrow and pillow. Because the container has no internet access, Claude can't install other packages at runtime.